**`kubectl logs` loop for a compromised Helm MCP tunnel**

This `kubectl logs` loop saves the logs of a Helm-installed Claude Enterprise MCP tunnel during a compromise response. It runs twice, with `--previous=false` and then `--previous=true`, so both current and previous logs are appended to `~/tunnel-logs.txt`. Substitute your install name if it isn't `mcp-tunnel`.

```bash
for p in false true; do
  (umask 077; kubectl logs -n mcp-tunnel -l app.kubernetes.io/instance=mcp-tunnel --previous=$p \
    --all-containers --prefix --timestamps --tail=-1 --ignore-errors --request-timeout=20s >> ~/tunnel-logs.txt)
done
```